At a three-person startup, one Claude credential powers everything: the founders' laptops, the automated tests and the live product. When usage jumps, nobody can tell whether customers or a test run caused it. When a laptop goes missing, shutting off the credential would take the live product down too.

Where possible, a team should use different Claude API keys for development, testing and production. Separate keys let the organization correlate usage with each internal use case, which answers the question of what caused a jump. They also contain the damage from a compromise, because the team can quickly disable only the affected use case. With three keys, the missing laptop would mean turning off the development key while the production and testing keys stay in service.